**Q: So once an MCP feature is deprecated, it gets deleted at the twelve-month mark, right?**

Twelve months is a floor, not a deadline. SEP-2596, the Model Context Protocol feature lifecycle policy created 2026-04-17, makes removal permissive: when the minimum window has passed, the Core Maintainers may remove the feature, but nothing happens automatically. They can leave it in the Deprecated state for as long as the ecosystem needs, which may be far longer than a year, so SDKs are not racing the calendar. The floor has an exception. If a feature presents an active security risk, expedited removal approved by the Core Maintainers can shorten the window, though at least ninety days must separate deprecation from the earliest removal.